The manager who owns a company policy gets a direct message saying that a fix has been assigned to her. She wants to know what such a note should tell her and where to see the rest.

The note comes from the gap-surfacer skill in the regulatory-legal plugin of Anthropic's claude-for-legal repository, which gives Claude this template for assignment messages:

```
📋 New compliance gap assigned to you

Gap: [GAP-ID] — [requirement, one sentence]
Regulation: [name + link]
Policy affected: [policy name or "new policy needed"]
Due: [reg effective date]

View full gap tracker: /regulatory-legal:gaps
```

She learns the gap's ID, the requirement in one sentence, and the regulation with its link. The policy line names the affected policy, or reads "new policy needed". The due date is the regulation's effective date. The `/regulatory-legal:gaps` command shows the full tracker. Claude sends this Slack DM only after the user has previewed and approved it.